**Head and tail in the append-only rule**

Head and tail are the two places where new information could go in a Claude API conversation. The head is the start of the request, where content has already been sent; the tail is the end of the transcript. On models with preserved thinking, such as Claude Fable 5.2 and Sonnet 5.5+, each `thinking` block's `signature` records the `system` prompt, `tools` and earlier messages, so rewriting them invalidates later blocks. Every append-only recipe treats the transcript as the source of truth and adds later information at the tail, never in the head.